A developer tools team generates release notes with a shell script. They plan to route it through their AWS account and hope to use the `ant` command-line tool (CLI) against `https://bedrock-mantle.us-east-1.api.aws/anthropic/v1/messages`, expecting it to sign requests with their AWS credentials.

The `ant` CLI doesn't sign requests for Amazon Bedrock's `bedrock-mantle` endpoint, the one that serves Claude through the Messages API. For that endpoint, the team uses cURL or the SDK. In a shell script, cURL signs the request with `--aws-sigv4 "aws:amz:us-east-1:bedrock-mantle"` and `-u "$AWS_ACCESS_KEY_ID:$AWS_SECRET_ACCESS_KEY"`, plus the header `x-amz-security-token: $AWS_SESSION_TOKEN`. In Python, the SDK route is the `AnthropicBedrockMantle` client, installed with `pip install -U "anthropic[bedrock]"`.

Amazon Bedrock's other endpoint, `bedrock-runtime`, which hosts the `InvokeModel` and `Converse` APIs, can be called from the CLI.